The text editor tool in the Claude API is useful even though modern code editors already include AI assistants. It fits three situations in particular: building an application that needs to edit files programmatically, working in an environment with no access to a full-featured code editor, and integrating file editing directly into a Claude-powered application. In each case the developer provides the functions that carry out Claude's file requests.